A platform engineer connected the company's ticketing system to Claude Desktop on third-party (3P) for tasks. Now colleagues want to look up tickets in quick conversations too, and she expects to write a second set of approval rules.

One set is enough. The MCP servers she provisions via `managedMcpServers` are available in Chat with the same tool permissions and approvals as tasks. A ticket tool that asks for approval in a task follows the same rule in a Chat conversation.

Three cases can run without a prompt, and she should account for them when testing. A plugin's mod can skip the prompt when it calls a tool that has no policy. The built-in web search runs without a prompt. In Claude Desktop 20.3155.0 or later, some read-only tools run without one as well.